Twelve tools, split evenly between two name prefixes, appear in one Claude plugin marketplace listing. Six begin with `get_`: `get_api_key_info`, `get_crypto_asset_networks`, `get_margin_leverage_multipliers`, `get_portfolio_history`, `get_portfolio_holdings` and `get_ticker`. The other six begin with `list_`: `list_assets`, `list_available_currencies`, `list_card_transactions`, `list_cards`, `list_earn_configs` and `list_operation_history`. All of them belong to the Bitpanda Claude Plugin.